**Our PAC script sends AWS hosts and our plugin marketplace host to different proxies. Does Claude Desktop on 3P respect that for marketplace sync and Bedrock sign-in, or does it reuse the inference proxy?**

Both use the app proxy, resolved for the specific host being contacted. That applies to sync of the plugin marketplaces you configure and to the `aws` CLI calls that the app makes for Amazon Bedrock sign-in. The app proxy comes from the managed configuration key `egressProxyUrl` or `egressProxyPacUrl` if one is set (Claude Desktop 1.44121.1 or later), and from the OS proxy settings otherwise. Because resolution is per host, a PAC (proxy auto-configuration) script can give these calls a different answer from the one it gives your inference endpoint.